# Questions and answers: names, labels and filings in the earnings-analysis workflow

These answers describe the workflow of the earnings-analysis skill, part of the earnings-reviewer plugin in Anthropic's anthropics/financial-services repository.

**Where is Claude told to look for a company's newest earnings release?**
One route is the investor relations site, at `investor.[company].com` or `[company].com/investors`, where releases under "Press Releases," "News" or "Earnings" can be sorted by date. If that site is unclear, the alternatives are web search or SEC EDGAR, where the date of the most recent 10-Q or 10-K filing can be checked.

**Why search SEC filings by ticker symbol?**
The name a company files under may differ from its common name, as with "Meta Platforms, Inc." and "Facebook." The workflow recommends the ticker symbol as the reliable way to find filings.

**Which filing matches which quarter?**
The 10-Q is the quarterly filing. When the quarter is Q4, the one to look for is the annual 10-K.

**Do companies write quarter names consistently?**
They do not. "Q1 2024," "Q1 FY24," "First Quarter 2024" and "1Q24" are all forms to recognize, as are "Third Quarter Fiscal 2024," "Q3 FY2024" and "3Q FY24." Release titles vary too, for example "[Company] Reports Q3 2024 Results" or "[Company] Q3 Revenue Grew 15% Year-over-Year."

**What months do Apple's and Walmart's quarters cover?**
Per the workflow, Apple's fiscal year ends in September, with Q1 in Oct-Dec, Q2 in Jan-Mar, Q3 in Apr-Jun and Q4 in Jul-Sep. Walmart's ends in January, with Q1 in Feb-Apr, Q2 in May-Jul, Q3 in Aug-Oct and Q4 in Nov-Jan.